Every Monday, Jamal, a performance marketing lead at a fintech app, assembles a review: model results, attribution, signs of diminishing returns, regional tests, ad creative, odd spending and broken data feeds. He wants to know which of these Claude can pull for him.

The Lifesight connector, which links Claude to a Lifesight marketing measurement workspace, has measurement and reporting tools that match his list. For Marketing Mix Modeling (MMM) there are `get_mmm_report` and `list_mmm_models`. Attribution and channel comparison have `get_attribution_report` and `compare_channel_measurements`. Saturation has `get_channel_saturation_curves`, geo experiments have `get_geo_experiments`, and creative has `get_creative_performance`. For spend anomalies and data-source health there are `detect_spend_anomalies` and `get_data_source_health`.

Jamal explores these areas with natural-language questions. What comes back depends on his workspace's models, experiments and connected data sources.